**Your app refreshed a Slack token. How does the vault copy catch up?**

After an OAuth refresh, the MCP credential kept in a Claude Managed Agents vault (beta) holds the old tokens and can be rotated in place. Java code points at it with the `id()` of the object returned when it was created, names its vault, and supplies a new `auth` value. The Anthropic Java SDK method is `client.beta().vaults().credentials().update`, and the request class is `CredentialUpdateParams`.

```java
var newAuth = BetaManagedAgentsMcpOAuthUpdateParams.builder()
    .accessToken("xoxp-new-...")
    .expiresAt(OffsetDateTime.parse("2026-05-15T00:00:00Z"))
    .refresh(BetaManagedAgentsMcpOAuthRefreshUpdateParams.builder()
        .refreshToken("xoxe-1-new-...")
        .build())
    .build();

client.beta().vaults().credentials().update(credential.id(),
    CredentialUpdateParams.builder().vaultId(vault.id()).auth(newAuth).build());
```